To reach GitHub's MCP endpoint at `https://api.githubcopilot.com/mcp/`, an agent in Claude Managed Agents (beta) must declare the server and also expose its tools. Authentication is left out at this stage, because each session brings the credential in a vault attached with `vault_ids`. The two declarations are `mcp_servers` and a `tools` entry of type `mcp_toolset`, linked by the name `github`. With the Python SDK:

```python
agent = client.beta.agents.create(
    name="GitHub Agent",
    model="claude-opus-5-6",
    mcp_servers=[{
        "type": "url",
        "name": "github",
        "url": "https://api.githubcopilot.com/mcp/",
    }],
    tools=[{"type": "mcp_toolset", "mcp_server_name": "github"}],
)
```